**Troubleshooting the Claude Files API in Python**

**A message that worked earlier now fails.** Check whether the file it references has expired. Any Messages API request whose `file_id` points to an expired file fails. The expiry time is reported as `expires_at` on the object returned by `client.files.upload`. Since an expiry set at upload can't be extended, upload the file again and use the new object's `id` in the content block.

**`expires_at` is sometimes missing.** The field behaves differently depending on how the request is made. Calls through `client.files` without a beta header give `expires_at` as `None` for a file that never expires. Requests that still send the `files-api-2025-04-14` beta header receive the field only when an expiry was actually set. Moving to `client.files` and dropping the header gives a consistent test:

```python
import anthropic
from pathlib import Path

client = anthropic.Anthropic()

uploaded = client.files.upload(file=Path("report.pdf"))
if uploaded.expires_at is None:
    print("This file has no expiry")
```

**`client.files` doesn't work as shown.** Look at the installed SDK version. The Files API is out of beta, and the header-free `client.files` interface needs Anthropic Python SDK 0.124.0 or newer. Upgrade if the version is lower.

**An upload doesn't go through.** Compare the file with the two limits: no file may exceed 500 MB, and the whole organization shares 1 TB of storage. If stored files have filled that allowance, delete the ones you no longer need. Deleting is a free operation.

**The feature is absent on your cloud platform.** Neither Amazon Bedrock nor Google Vertex AI provides the Files API, and no change to your code will enable it there.